**The user message as sent is the version to keep**

A user message in a Claude API conversation may hold more than the opening request: context that application code attached, or words the user typed during a tool loop, which are added to the user message. On models with preserved thinking, such as Claude Fable 5.2, code-added context must be saved together with its message. If it isn't, the following request presents different content ahead of the same thinking.